Web search and web fetch are two separate Claude Platform tools that both access the web but serve different needs. The web search tool searches the web and cites results. The web fetch tool fetches and reads content from specific URLs, adding live web content to Claude's context. Their basic versions are `web_search_20250305` and `web_fetch_20250910`. Both are server tools, which means the Claude API runs them internally.